Archiving finished threads is how a long Claude Managed Agents multiagent session (beta) gets room for more delegation. Every subagent that the coordinator agent spawns runs in a child thread, a context-isolated event stream with its own conversation history. A session holds at most 25 of them, and the count makes no distinction between threads that are working and threads that sit idle. Once the earlier work is complete, archiving those threads lets the session take on new ones.